**Q: We've used the PR Review Toolkit for a while, and my understanding is that a default `/pr-review-toolkit:review-pr` run treats all six agents as relevant no matter what I changed. Correct?**

Not quite. The command picks agents according to the changes, and only code-reviewer, which covers general quality, is always applicable. The others depend on conditions:

- pr-test-analyzer applies if test files changed.
- comment-analyzer applies if comments or docs were added.
- silent-failure-hunter applies if error handling changed.
- type-design-analyzer applies if types were added or modified.
- code-simplifier comes in after the review has passed, to polish and refine the code.